**Three routes for changing workspaces on Claude Platform on AWS**

Archiving an old workspace, giving one a new name, or creating another can be done in three places on Claude Platform on AWS. For an API call, use the workspace endpoints of the Admin API. For a web page on the AWS side, open **Workspaces** in the AWS Console. Someone working at `platform.claude.com` can use the Claude Console's own **Workspaces** page, provided they hold the Admin role rather than the Developer role.